Access Transparency, the feature that records Anthropic personnel access to covered data, follows different rules for a company that offers Enterprise Frontier Safeguards (EFS, in beta) to its customers. Those rules are confined to the organization that carries the customers' traffic. This holds on Claude Platform on AWS, on Claude Platform, and on Claude Models on Google Cloud (Anthropic managed).